**Step 0 of contact-actions: load context**

The contact-actions skill in the partner-built Common Room plugin opens with a step called Load Context. It instructs Claude to fetch the `Me` object, which provides the user's segments. The audience then defaults to "My Segments", and it is widened only when the seller asks for a wider one. This happens before the audience is defined, cleaned or previewed.